A weekend project that writes bedtime stories has started earning money, and its author wants a script that reports what Claude costs him each day. He signed up for the Claude Console as an individual and cannot create the admin credential that the script needs.

An individual Claude Console account can't create an Admin API key. The first step is to set up an organization on the Organization settings page of the Claude Console, at `platform.claude.com/settings/organization`.

With a Claude Console organization in place, the Usage and Cost Analytics API (in beta), which reports historical token usage and cost, accepts a Console Admin API key. It also accepts another Admin API credential, such as an access token with the `org:admin` scope. For the SDK or the `ant` CLI, a key goes in `ANTHROPIC_API_KEY`; a token goes in `ANTHROPIC_AUTH_TOKEN`, with `ANTHROPIC_API_KEY` unset.